A data analysis agent in Claude Managed Agents (beta) can find its libraries ready the moment it first uses its cloud sandbox. Group the dependencies by package manager and put them in the environment's `packages` field, shown here with the Python SDK. One condition applies under `limited` networking: dropping `"allow_package_managers": True` from this call gets it rejected with a 400 error.

```python
environment = client.beta.environments.create(
    name="data-analysis",
    config={
        "type": "cloud",
        "packages": {"pip": ["pandas", "numpy", "scikit-learn"], "npm": ["express"]},
        "networking": {"type": "limited", "allow_package_managers": True},
    },
)
```